Half-finished replies are being saved in a theater box office chat. The widget treats a short silence as the end of the message, and the cut-offs happen whenever a customer pastes a link to a review.

The silence is normal for the web fetch tool in a streamed Messages API response. Fetch events travel in the same stream as the text, and the stream pauses while the content is retrieved. With `claude-opus-5-6` and streaming enabled, the order is:

1. A `content_block_start` event opens a `server_tool_use` block named `web_fetch`.
2. The URL streams as an `input_json_delta`.
3. The stream pauses while the fetch runs.
4. A new `content_block_start` event delivers the `web_fetch_tool_result` block.
5. Claude's response continues.

The widget should treat the gap after step 2 as waiting time and keep reading events instead of finalizing the message.